**Q: My understanding is that the dedupe command in Anthropic's claude-code repo posts whatever its search turns up. Is that how it works?**

Not quite, because a filtering step sits between searching and posting. Step 4 of `.claude/commands/dedupe.md` in anthropics/claude-code has Claude feed the earlier results into another agent. That agent's job is to filter out false positives, which the command describes as issues "that are likely not actually duplicates of the original issue."

The step also has an exit condition: "If there are no duplicates remaining, do not proceed." When the filtering agent rejects every candidate, Claude is told to stop there, so it does not go on to the final step of posting duplicates with the comment script.